Pointing an eval report at a file takes two pieces of information: what type of file it is and where it lives. In the claude-api skill's hill-climbing workflow for Claude apps, the type goes in `kind` (values include `image`, `svg`, `html`, `pdf`, `json`, `text` and `file`) and the location goes in `ref`, a path relative to the flow root for full and lite reports alike. A description can be added as `alt` or left out. The resulting object is one entry of an `attachments` list:

```json
"attachments": [{"kind":"html","ref":"v2/out/case_3.html"}]
```